Planning a sprint in Canopy, a JIRA-like project management app, means seeing the backlog and the sprint together: backlog at left, sprint at right, split by a divider that can be resized, or shown as tabs on smaller screens. Users choose the sprint from a dropdown, start a new one with "Create Sprint", and edit a sprint inline, with its name, dates and goal as the details shown. This layout is the sprint planning view specified in `prompts/canopy/BUILD_PLAN.md` within Anthropic's archived anthropics/riv2025-long-horizon-coding-agent-demo repository.